**Q: New to Claude Desktop, two small questions. Can I keep one chat visible while I do something else in the main window? And does the file editor in Code save by itself?**

Yes to both, as of Claude Desktop v2.37337.1 (2026-10-13). That release added "Open in new window" for chats, which lets a conversation stay open in its own window beside the main one. It also added Auto save to the editor in Code's Files pane. If you would rather save your edits yourself, the pane menu has an option to turn Auto save off.